When Anthropic's skill-creator plugin (anthropics/claude-plugins-official) runs in Improve mode, a record shows which version of the skill performs best and how the versions progressed. The best performer's version identifier is stored in `current_best` (for example `"v2"`), the start of the improvement as an ISO timestamp in `started_at`, the skill under improvement in `skill_name`, and the versions themselves in `iterations`. This record sits at the workspace root and is named `history.json`.